Noor adds a "start now" button to a Go web app used by a newsroom's data desk. The button should kick off an existing deployment. She reuses a variable that already holds the deployment, assigns the result to it and gets a type mismatch.

The Anthropic Go SDK handles this with the beta method `client.Beta.Deployments.Run`. It takes a context, the deployment ID and `anthropic.BetaDeploymentRunParams`, and it sends POST /v1/deployments/{deployment_id}/run:

```go
var params anthropic.BetaDeploymentRunParams
run, err := client.Beta.Deployments.Run(ctx, deploymentID, params)
```

The mismatch arises because `Run` returns `*anthropic.BetaManagedAgentsDeploymentRun`, an object for the run itself. Neighboring methods such as `Pause`, `Unpause` and `Archive` return `*anthropic.BetaManagedAgentsDeployment` instead. Noor stores the result in a separate `run` variable.